When a plant's good, scrap and rework counts do not add up to its total count, two sources of data are in disagreement. Claude's instructed response is to put that discrepancy in the report. The check is one of five sanity checks run before OEE (Availability × Performance × Quality) is reported, and it appears in `reference/oee.md`, the OEE reference of the daily-production-report skill in the Claude for Manufacturing plugin.